A custom Agent Skill's `name`, declared in the YAML frontmatter of `SKILL.md`, stays fixed across versions on the Claude API. Whenever you create a new version, the `name` in the uploaded `SKILL.md` must match the name the Skill already has. The same value is the directory name in the code execution container, `/skills/{skill-name}/`. New versions are complete snapshots, so `SKILL.md` is part of every upload along with the Skill's other files.